**Two `model` fields with the advisor tool. Which is which?**

*First time using the beta advisor tool in the Claude API. Where does each model ID go?*

The top-level `model` on the request names the executor, the faster and lower-cost model that generates most of the tokens. The `model` inside the advisor tool definition names the advisor, the higher-intelligence model consulted for planning. This request fragment shows only the two relevant fields:

```json
{
  "model": "claude-sonnet-5",
  "tools": [
    {"type": "advisor_20260301", "name": "advisor", "model": "claude-opus-5-6"}
  ]
}
```

Here `claude-sonnet-5` executes and `claude-opus-5-6` advises. Take care not to swap them: that would leave an advisor less capable than its executor, and an invalid pairing comes back as `400 invalid_request_error`.